A graduate student in finance is studying how share prices move around payout announcements and new listings. She needs past prices, the dates of company events, and what executives said on earnings calls, and she is checking whether one provider covers all of it.

viaNexus, a financial data marketplace available to Claude through the viaNexus vAST listing in the Claude marketplace, names each of these among its data types. It gives access to real-time and historical stock prices, dividends, stock splits, IPOs (initial public offerings), corporate actions, fundamentals, news, earnings transcripts, index data, estimates and global macro data. For her project, the historical prices, dividends, IPOs and earnings transcripts are the relevant items. One condition applies: vAST lets an agent discover and query only the datasets that the user's subscription authorizes, so her subscription has to include the ones she plans to use.